Mei likes to open every conversation politely. She types "Hi, Claude" before explaining what she needs, and she wonders whether that greeting locks her into the wrong model when her university department has automatic model selection switched on.

It doesn't. Auto, the model router in Claude Enterprise (released in beta December 14, 2026), waits to pick a model until there is a specific task, such as drafting a document or analyzing data. A chat that begins with a greeting like "Hi, Claude," or with a general question, usually starts on Claude Sonnet 5.5 while there is nothing yet to match. When Mei follows up with an actual request, say, analyzing survey data, Auto has a task to match and picks among Haiku 5.5, Sonnet 5.5 and Opus 5.5. After that pick, the conversation generally stays on the chosen model.